**The message `failed; blocking because onFailure is "block"`**

`failed; blocking because onFailure is "block"` appears in the tool result when a Claude Agent SDK `PreToolUse` hook on Bash fails while its matcher has the block option set. It is the text to look for when testing: make the callback raise an error, then ask Claude to run a Bash command. Claude doesn't see your error text. The option needs TypeScript Agent SDK v0.3.317 or later, or Python Agent SDK v0.2.177 or later.

```python
async def check_policy(input_data, tool_use_id, context):
    raise RuntimeError("test failure")

HookMatcher(matcher="Bash", hooks=[check_policy], on_failure="block")
```